`GET /v1/organizations/plugins/{plugin_id}/installation_settings`, part of the Plugins API for Claude Enterprise organizations, returns a list with two kinds of entries for an organization-owned Plugin. One kind is the Plugin's own organization-wide setting. The other is the setting that each RBAC Group holds for that Plugin. An installation setting says which members the Plugin is for. The organization-wide entry is not always present: while the Plugin inherits its marketplace's default, the list leaves it out.